**Q: Influencer posts. How does marketing-claims-review in claude-for-legal handle them?**

Influencer content is one of four fact patterns that this product-legal plugin skill marks as sitting inside an additional disclosure regime. For such content, it tells Claude to research three kinds of current requirements: tagging, clarity and conspicuousness. The research is tied to the specific channel and the specific audience, so Claude is meant to find the rules for where the post runs and who sees it. The skill's general instruction for all four patterns also applies: cover the applicable jurisdictions, include platform policies and sector-specific rules, and verify currency, because these regimes are updated frequently.